Tagging an archive of old support tickets involves many requests, and none of them needs a live reply. For asynchronous work of that size, Anthropic offered processing at half the standard Claude API cost. The offer started in beta on October 8, 2024, and the beta header requirement ended on December 17, 2024. The feature that handles such jobs is the Message Batches API.